The quote-build skill in Anthropic's Claude for Manufacturing plugin checks a requested delivery date against shop load in Step 7. It reads the planning export and answers whether the date is achievable given work already committed, plus material and outside-processing lead time. Work content is setup plus run hours by work center, taken from each operation's winning rung (the best available source on the skill's ladder of hours), and the check names that basis. If the date cannot be met, the skill says so and gives the earliest date that can. Without a planning export, the quote states a lead time with an explicit "not checked against shop load" caveat.